**When should a C# loop stop reading a Claude Managed Agents stream?**

*I exit on any idle status, and sometimes the work isn't finished. Isn't idle the same as done?*

Not always. An idle whose stop reason is `BetaManagedAgentsSessionRequiresAction` doesn't end the loop, so keep reading. Stop on a `BetaManagedAgentsSessionStatusIdleEvent` with any other stop reason, or on a `BetaManagedAgentsSessionStatusTerminatedEvent`. Log the idle event's `StopDetails` too, since it can show a refusal.

```csharp
using var stream = await client.Beta.Sessions.Events.WithRawResponse.StreamStreaming(session.ID);
// Send the user message here.
bool done = false;
await foreach (var e in stream.Enumerate())
{
    switch (e.Value)
    {
        case BetaManagedAgentsSessionStatusIdleEvent idle:
            Console.WriteLine($"Idle: {idle.StopReason.Type.Raw()} {idle.StopDetails}");
            done = idle.StopReason.Value is not BetaManagedAgentsSessionRequiresAction;
            break;
        case BetaManagedAgentsSessionStatusTerminatedEvent:
            done = true;
            break;
    }
    if (done) break;
}
```

The methods shown belong to the beta API under `client.Beta`.